**I send a few extra headers to our LLM gateway from Claude Code, and now I see `Invalid ANTHROPIC_CUSTOM_HEADERS · Fix the environment variable`. How do I tell which header is broken?**

Count to it. One of the header names or values you set in `ANTHROPIC_CUSTOM_HEADERS` has a character that an HTTP header can't carry, such as a NUL byte, a curly quote, or a zero-width space. The description identifies the faulty `Name: Value` pair by number:

```text
distinct header 2 of 3 parsed from ANTHROPIC_CUSTOM_HEADERS
```

Here the second of three pairs is at fault. Claude Code doesn't repeat the name or the value, since you chose both. To fix it, keep one `Name: Value` pair on each line and rewrite the pair that the message counts.